`baa_confirmation_required` is an HTTP 400 error code from the Claude API's Update Workspace endpoint, found in `error.details.error_code`. It means that the organization has a Business Associate Agreement (BAA), which does not cover Enterprise Frontier Safeguards, and that the request changed nothing. The change has to be made in the Claude Console instead, with confirmation that no protected health information (PHI) will be sent to the Workspace.